`confirm-visits` is a skill included in Appointment Booking for GoHighLevel, a MakeBox plugin in the Claude marketplace. It does three things. It checks which coming GoHighLevel appointments are confirmed, it reads what customers answered, and it sends a short confirmation text to the rest. The text goes out after approval. One request it is meant for is someone asking who confirmed.